An engineering manager, Olu, keeps learning about off-system UI after it ships. Drift from a design system is cheapest to catch before merge, but nobody remembers to check each pull request.

A scheduled task in Claude Cowork does the remembering. Olu asks Claude to set one up, or opens Scheduled in the sidebar, and has it run `/drift-review`, the team's custom review skill, twice a day:

```
Set up a scheduled task for weekdays at 10am and 4pm: check open PRs labeled "ui" and Design-QA/Sprint-42 for new screens, run /drift-review on each, and draft the drift report as a PR comment or a #design-system post for me to approve.
```

The reports arrive as drafts for his approval. Because this task uses a folder on his computer, the computer must stay on and awake with the Claude desktop app open so Claude can access it.